**Q: New to Claude at work. My skills list is split into three parts. What does each one mean?**

On Team and Enterprise plans, Claude sorts skills by where they came from.

Personal skills are the ones you created or uploaded yourself.

Shared with you holds skills that colleagues have shared with you. They stay off until you turn them on, although on Enterprise plans some arrive already turned on.

Organization skills covers skills published to your organization and skills your owner has provisioned. These work differently from shared ones: you install them from the directory rather than enabling them from the list.